**New to this. On self-hosted Claude Managed Agents, how does a worker prove who it is when it asks the server for jobs, and what does that cover?**

It uses an environment key. Workers are the programs that poll your server for work and run the agent's shell and file tools in your sandboxes. Each is either an `ant beta:worker` command or an SDK worker, and the ones that poll the server hold this key.

An environment key is scoped to a single environment: it authenticates that environment's work queue and the sessions of that environment. You create environments, along with their keys, using the admin CLI, `cma-server-admin`. It is a separate credential from the server API key that your applications hold.